**Replacing a fixed sleep with a real signal**

A developer of a subtitle-generation tool added a 30-second pause after each agent turn, hoping that the output files on the team's self-hosted Claude Managed Agents server would be ready by then. Short jobs wait needlessly and long jobs still come up incomplete.

The server has a signal for this. When it has finished copying a turn's outputs (files the agent writes under `/mnt/session/outputs`), it sends a `session.files_synced` event. The tool can list the session's events and download once that event shows up, using a time limit because a turn that changed no outputs produces no such event.

File events like `session.files_synced` are in preview and may change. To get them, a request must include `self-hosted-files-2026-12-09` in the `anthropic-beta` header, and event-list requests carry `managed-agents-2026-04-01` alongside it.